**Go client: which field shows that a self-hosted Managed Agents session is retrying?**
*I've been polling `Status` and it just says `running` the whole time.*

`Status` won't tell you. On a self-hosted Claude Managed Agents server, a session stays `running` during retries, and the `rescheduling` status never appears, so filtering on it returns nothing. Watch for `session.error` events instead, and check whether the event's retry status has the type `retrying`. In the Go SDK the field is `RetryStatus`, the same spelling C# uses. Java and PHP call it `retryStatus`, and elsewhere it's `retry_status`. Base your retry indicator on those events rather than on the session's status.